A test harness might store Claude Opus 5.6's reasoning summary in one list and its reply in another. With the Anthropic Python SDK for the Claude API, the request turns on adaptive thinking, opts in to summarized thinking text and sets effort to `high`. The two parts then arrive as separate blocks in `response.content`, with the summary in `block.thinking` and the reply in `block.text`.

```python
response = client.messages.create(
    model="claude-opus-5-6",
    max_tokens=16000,
    thinking={"type": "adaptive", "display": "summarized"},
    output_config={"effort": "high"},
    messages=[{"role": "user", "content": "Is 221 prime?"}]
)

summaries, replies = [], []
for block in response.content:
    if block.type == "thinking":
        summaries.append(block.thinking)
    elif block.type == "text":
        replies.append(block.text)
```